**Decision guide: when a commerce-agents digest job fails**

The scheduled digest in Anthropic's commerce-agents repository is the script `run_morning_digest.py`, an unattended merchant-agent run meant for a job scheduler. Its README suggests launching it from any job runner on the store's morning schedule, saving the `--out` file as the job's artifact, and using the exit status to drive retries. The questions below cover what to look at when a run ends badly.

**Did the job exit with status 2?** No credential worked. The runtime's default client reads either `ANTHROPIC_API_KEY` or `ANTHROPIC_AUTH_TOKEN`, and the README advises supplying the value from the runner's secret store, so that is the place to check.

**Did the job exit with status 1?** Something other than credentials failed. The script uses 1 for any failure that is not a credential failure.

**Can running it again alter the store?** A repeat run cannot apply a change. Two conditions produce this result together. The config built by the script keeps `require_host_approval` on, and the session opens with nothing approved. A retried digest may stage a change, which leaves it awaiting approval, but it never applies that change.

| Exit status | Meaning |
|---|---|
| 2 | No credential worked |
| 1 | Any other failure |